# Side-by-Side Comparison: The Two Families of Claude API Cost Levers

Every way of lowering Claude API spend belongs to one of two families, and the family determines when the lever is pulled and who has to agree to it.

| | Free wins | Tradeoffs |
|---|---|---|
| Members | Prompt caching, input-token hygiene, loop hygiene, output-token hygiene, batch processing | Budgets, effort, model choice, multi-model architectures |
| Effect on the bill | Lower | Lower |
| Effect on output quality | None | Savings are paid for with quality |
| Position in the work | First | Last |
| Condition for adoption | May be applied directly when edits were requested; otherwise proposed | Explicit acceptance of a measured quality cost |

**Reading the third row.** A free win changes what you pay for the same result. A tradeoff changes what the model can do, so pushing it too far loses quality that the free wins never put at risk. This difference explains the fourth row: savings that cost nothing in quality are collected before savings that do.

**The head of the left column.** Prompt caching, which bills previously cached input at the model's cache-read rate, leads even the other free wins. It goes in ahead of any other lever and is never switched off afterward, since it makes resent input cheaper while leaving the answers as good as they were.

**Reading the last row.** Suppose that a team considers lowering effort on a document-summarizing agent. The proposal should show two numbers together: the money saved and the quality lost, as measured. The person who owns the workload then accepts or declines. Shipping the lower setting with only the saving on display would trade accuracy for cost silently, which is the outcome that this condition exists to prevent.